**Claude Code plugins can't declare components outside their own directory**

Pointing a component at a folder beyond the plugin root doesn't work in Claude Code, whether the plugin loads in place or from the cache. A declared path such as `../shared-utils` is refused, and so is a symlink that exits the plugin, unless it is a link between plugins within one marketplace. Paths in `plugin.json` and in marketplace entries face the same test. The rest of the plugin loads, the refused component is missing, and the error reads `path escapes plugin directory`.